A Claude Platform workspace that has no key attached is left unaffected, even when other workspaces in the same organization have one. If an admin attaches a key to one workspace and none to a second, the second workspace sees no change. This follows from the way customer-managed encryption keys (CMEK) are applied, which is per workspace, in the Claude Console or with the Admin API.